**Catching mod bugs before a session sees them**

A Claude Code mod responds to events through its hooks, and a mistake in one of those hooks is better found before it shows up in a real session. You can check the hooks offline: write tests that load the mod, fire the events its hooks handle in the same manner Claude Code fires them, and inspect the outcome. These tests need no network, no signed-in account, and no session. The command that runs them from your shell is `claude plugin test`.